**Postmortem: a transcript tool that showed blank advice and then hit a 400**

*Context.* A team built a transcript viewer for a coding agent on Claude Managed Agents (beta). The agent ran on `claude-sonnet-5-6` with `claude-opus-5-6` as its advisor, a model that the session's primary thread can consult mid-turn for guidance.

*Symptom 1: an unknown thread.* The viewer listed a thread it could not match to any subagent. It was an advisor consultation. Such a thread shows up in the session's thread list with `agent` equal to `{"type": "advisor", "model": ...}`, holding the configured model, and its `parent_thread_id` points at the primary thread. The viewer had also counted it toward the 25-child-thread limit, from which advisor threads are exempt.

*Symptom 2: no advice text.* The `agent.thread_message_received` event carried this content:

```json
[{"type": "redacted"}]
```

Nothing was lost. The advisor model's policy decides whether a client can read advice, matching the result variants of the Messages API advisor tool. A model that gives plaintext results there delivers readable text here, and a model that gives redacted results delivers the placeholder on every client surface. Claude Opus 5.6 is a redacted advisor, so the agent read the complete advice on the server while the viewer could not.

*Symptom 3: a rejected event.* A "resend context" button copied earlier content, placeholder included, into a new event. Clients are not allowed to send `redacted` blocks, so the request failed with a 400.

*Actions.*
- Label advisor threads by their `agent` value and leave them out of the child-thread count.
- Display "advice delivered to the agent" for redacted content.
- Strip `redacted` blocks from anything the client sends.
- Close the request for an advisor-reasoning panel, because advisor thinking is never surfaced, whichever model advises.